Rafael, a data engineer, agreed to let his gateway team test on his laptop. He starts `claude --permission-mode auto`, opens `/status` before typing anything, and finds that the **Auto mode server** row already reads `Disabled`.

When the row shows `Disabled` as soon as the session starts, Claude Code is sending requests without auto mode's server-side checks. Two environment variables are the things to look for. For the session under test, Rafael removes `CLAUDE_CODE_AUTO_MODE_SERVER=0` from both his settings files and his shell. If the gateway accepts beta features, he also removes `CLAUDE_CODE_DISABLE_EXPERIMENTAL_BETAS=1`, the variable that stops Claude Code from sending pre-release capabilities. A gateway set with `ANTHROPIC_BASE_URL` that needs that second variable keeps it, with `CLAUDE_CODE_AUTO_MODE_SERVER=1` set alongside it. After each change, he restarts Claude Code and checks the row again.